Timing decides which Anthropic Java SDK call attaches an uploaded file to a Managed Agents session. If the session does not exist yet, include the file in the create request with `.addResource(...)` on `SessionCreateParams.builder()`. If the session is open already, call `client.beta().sessions().resources().add(session.id(), ...)` instead. Whichever moment applies, the file is described by the same class, `BetaManagedAgentsFileResourceParams`, with the uploaded file's ID set through `.fileId(file.id())`. Both calls are under `client.beta()`.

```java
// New session
var session = client.beta().sessions().create(SessionCreateParams.builder()
    .agent(agent.id())
    .environmentId(environment.id())
    .addResource(BetaManagedAgentsFileResourceParams.builder()
        .fileId(file.id())
        .mountPath("/data.csv")
        .build())
    .build());

// Existing session
client.beta().sessions().resources().add(session.id(), ResourceAddParams.builder()
    .betaManagedAgentsFileResourceParams(BetaManagedAgentsFileResourceParams.builder()
        .fileId(file.id())
        .build())
    .build());
```